Four choices go to the lawyer when a legal research tool finds few or no results for an authority cited in an inbound demand: a broader query, another research tool, a web search, or stopping with the `[SME VERIFY]` verification flag left in place. Anything from the web carries the tag `[web search — verify]` and needs checking against a primary source before reliance. Before listing them, Claude states the result count and the tool used. The procedure comes from `/demand-received`, a skill in the litigation-legal plugin of Anthropic's claude-for-legal repository.